**400 errors from the security posture endpoint**

A 400 from the Claude Compliance API endpoint `GET /v1/compliance/organizations/{organization_id}/security_posture` has three described causes. First, the required `anthropic-version` header is missing or holds a value that is not an available API version. Second, the request includes a query parameter; the endpoint accepts none, so it offers no filter. Third, the Compliance API is not enabled for the parent organization of the API key. The `x-api-key` header, unlike `anthropic-version`, is listed as optional.